**`updated_fields` is shared by three Claude Tag events**

`updated_fields` is a list that names what changed, and three Claude Tag Activity Feed events carry it:

- `ccr_agent_updated`, for the settings of a Slack channel or workspace
- `ccr_agent_proxy_profile_updated`, for a Bundle
- `ccr_agent_proxy_credential_updated`, for a credential

On the credential event, the list is empty when the organization uses a customer-managed encryption key or couldn't be checked for one. The Claude Tag API is in beta and restricted to Claude Enterprise organizations.